**Q: Our agent has a big tool library, chains lots of calls, and sometimes gets parameters wrong. Which Claude Platform features address that?**

A: Three features that Anthropic made generally available on February 17, 2026 match those problems. Tool search dynamically discovers tools from large libraries without loading all their definitions into the context window. Programmatic tool calling executes complex multi-tool workflows in code, which keeps intermediate results out of the context window. Tool use examples are sample tool calls that you place directly in your tool definitions; they demonstrate usage patterns and reduce parameter errors.